How much did requirements change once building had begun? Git log can answer: count the spec.md commits that carry a date later than the first plan.md commit for the same change, where spec.md is the design spec and plan.md is the implementation plan. For an earlier signal, take two git timestamps, one for the intent.md that captured the idea and one for the spec.md, and set the gap against the old requirements-plus-design cycle. These are, respectively, the lagging and leading indicators for the Design stage in "The AI-native SDLC playbook" from Anthropic.